**Q: If a user bails out of Linked billing approval with the Cancel button, what does my app get? Can I read that error as "user declined"?**

Clicking **Cancel** on the approval page means that no connection is made, and your app receives `access_denied` when the browser comes back. Every screen of the flow has that button.

Reading the error as a definite refusal would be a mistake. In Linked billing, which is a beta feature of Claude Platform OAuth, `access_denied` has other causes too. One example is a person who lacks the Admin or Billing role in any Claude organization eligible to link and then returns to your app. A message such as "Linking wasn't completed" fits better than "You declined."